**Q: I manage a team of reps. I figured `/pipeline-review` in Claude's Sales plugin was the command that produces best-case and worst-case revenue numbers. Have I got the right one?**

That's a different command. Best, likely and worst scenarios come from `/forecast`. In the Sales plugin for Claude, `/pipeline-review` does three other things. It analyzes the health of your pipeline, it flags risks, and it gives you a weekly action plan. Stale deals are the example of a flagged risk given in the plugin's Claude marketplace listing. So `/pipeline-review` is the command to run when you want to see where the pipeline is at risk and what to do about it during the week.